Two machine learning engineers disagree over whether a smaller model is good enough for one step of their pipeline, and each has only a hunch. CodeRabbit settles such questions for its Claude-based planning system with an evaluation harness, its infrastructure for scoring plan quality. David Loker, CodeRabbit's VP of AI, stated the rule in Anthropic's May 27, 2026 article, naming Claude tiers without versions: "If Haiku does as well as Sonnet on a given task, we use Haiku." The rule also runs the other way: "If the evaluation harness tells us the plan quality improves when we give Opus more room, we give it more room. We don't guess." CodeRabbit routes work among the tiers in order to optimize cost and latency.